To let several apps share one connection between Claude and a system, a company can build a server that exposes tools, such as `book_room`, and carries out each action through the system's own API. Reuse is possible because the server follows an open-source standard, so every app that supports the standard can work with that same server. The standard is the Model Context Protocol (MCP), and the server is called an MCP server.